**snapchat-ads-api-report-plan**

The snapchat-ads-api-report-plan skill belongs to Snapchat Ads – Automations.app, a plugin in the Claude marketplace on claude.com. It has two jobs. The first is drafting reporting requests for the Snapchat Marketing API. The second is checking four things: stats grain, windows, pagination and spend units. It is one of the 12 Snapchat Ads skills that the plugin offers.